Volunteers at a community food bank text questions to a small helper bot, which relies on a growing table of hand-written synonyms to find the right notice. "Where do I leave my car?" still misses the notice about the lot.

Semantic search replaces the table. It converts text into embeddings, vectors that capture meaning, and picks the nearest neighbor. Anthropic has no embedding model, so Claude Platform's embeddings guide demonstrates this with Voyage AI's `voyage-4` in Python:

```python
import numpy as np
import voyageai

vo = voyageai.Client()

documents = [
    "Volunteers may use the lot behind the warehouse.",
    "Saturday shifts begin at nine.",
]
query = "Where do I leave my car?"

doc_embds = vo.embed(documents, model="voyage-4", input_type="document").embeddings
query_embd = vo.embed([query], model="voyage-4", input_type="query").embeddings[0]

similarities = np.dot(doc_embds, query_embd)
print(documents[np.argmax(similarities)])
```

The query is wrapped in a list, and `[0]` extracts its single vector. `np.dot` scores each notice, which equals cosine similarity because Voyage AI embeddings have length 1. `np.argmax` returns the position of the best match.